**I've diffed my system prompt, tools and messages twice and they look identical, yet Claude's response still has a `prefix_binding_mismatch` entry. Surely that's an API bug?**

Identical-looking requests can still fail the preserved thinking prefix check, which tests whether the content before a thinking block matches what the block recorded. Three causes are worth checking when your diff comes up empty:

- An image or document passed by URL, where the content behind the URL changed while the address stayed the same.
- An MCP server whose tool list changed.
- A thinking block that was left out, moved, or put back into the history.

Work through those before concluding that nothing differs. The entry appears in the response's `input_transformations` array, which the Claude API returns under the beta header `thinking-binding-controls-2026-08-01`.